A server-side tool, such as web search or code execution, can hit its iteration limit and leave Claude's turn paused. In a loop you write yourself with the Anthropic Go SDK, the remedy is to keep the paused assistant response in the history and repeat the request without a new user message. You detect this case by comparing `resp.StopReason` with `anthropic.StopReasonPauseTurn`.

```go
// inside the for loop, after client.Messages.New returns resp
messages = append(messages, resp.ToParam())
paused := resp.StopReason == anthropic.StopReasonPauseTurn
if paused {
    continue
}
```